**A missing `outputSchema` in programmatic tool calling**

`outputSchema` is optional on a Model Context Protocol (MCP) tool, and hosts use it to generate precise return types for programmatic tool calling, where model-written code calls tools in a sandbox. When a tool has none, the simple path is preferred: the host accepts a generic type such as `any` or `string` and handles the unstructured output downstream. The real fix is for server authors to provide `outputSchema`.